The Salesflare connector for Claude gives Claude access to records held in the Salesflare CRM (customer relationship management system). Through it, a user can look up seven kinds of information: accounts, contacts, opportunities, tasks, notes, meetings and customer interactions. It also goes beyond lookup, since the same connector can create new CRM records or update existing ones, within the permissions of the connected Salesflare user.